# Reading a listing: a birding assistant that shows its research

The Swift below uses Claude for Foundation Models (beta, for the iOS 27, macOS 27, visionOS 27 and watchOS 27 betas) with Claude Sonnet 5. `session` is a `LanguageModelSession` built on `model`.

```swift
let model = ClaudeLanguageModel(
  name: .sonnet5,
  auth: auth,
  serverTools: [.webSearch(maxUses: 5)]                                      // A
)

let stream = session.streamResponse(to: "When do swifts migrate?")
for try await partial in stream {
  print(partial.content)                                                     // B
}

for case .response(let entry) in session.transcript {
  for segment in entry.segments {
    if let activity = entry.claudeServerToolActivity(for: segment) {         // C
      if case .webSearch(let search) = activity.content { print(search.query) }  // D
    } else if case .text(let text) = segment {
      print(text.content)
    }
  }
}
```

**A.** Web search is a server tool, one that Anthropic runs. `maxUses` is one of two optional arguments. The other is `domains`, set to `.allowing([...])` or to `.blocking([...])`. `.webFetch` accepts the same pair.

**B.** `partial.content` carries everything generated up to that point. Joining the elements together would duplicate text, since none of them is a delta.

**C.** A server tool call shows up in a `Transcript.Response` entry as a text segment with nothing in it. Testing for an activity before the `.text` case keeps that placeholder from being handled as prose. Ordinary segments return `nil` and fall through.

**D.** The `ClaudeServerToolActivity` value's `content` is matched against `.webSearch` to recover the search terms.

**What the listing can miss.** Suppose the app later adds a client-side tool, such as a sightings lookup that runs on the device. If the model calls it in the same turn as a search, the search result may come in a later response, and line C yields a call without an `outcome`. For calls matched with results, read `session.transcript.claudeServerToolActivities`, which spans the whole conversation.